`claude_artifact_send_id` is a string field on the `claude_artifact_sent_to_partner` activity, which Anthropic's Compliance API returns from `GET /v1/compliance/activities` when a member makes a Claude artifact export available to a partner application over a temporary link. The field is the tagged ID of that particular send. A new one is issued for every link created, so two sends of the same artifact to the same partner are distinct.